**Q: What did web search on the Anthropic API cost when it came out, and which models could use it?**

The launch price, announced on May 7, 2025, was $10 per 1,000 searches plus standard token costs. The search fee was therefore charged in addition to the usual cost of tokens. Three models supported the web search tool at that point: Claude 3.7 Sonnet, the upgraded Claude 3.5 Sonnet, and Claude 3.5 Haiku. Anthropic told developers to get started by enabling the web search tool in their API requests. Both the price and the model list describe availability as of that launch date.